**Is there a Docusign integration for Claude, and how do I get it?**

Yes. Docusign is listed as a plugin in the Claude marketplace, at claude.com/marketplace/plugins/docusign. The listing carries the tagline "Intelligent, secure contract management by Docusign", which tells you both its purpose, contract management, and whose product it is. To add it, go to that listing page and use the button labeled "Add to Claude", which opens in a new tab. The same page gives a short description of what the Docusign plugin does and names each of the tools that it provides.